A graduate student in a cell biology lab has just added Anthropic's Bio-Research plugin to Claude Code and wants to know where the instructions are for getting her workstation ready before she runs any models. They are in the plugin's scvi-tools skill, which lives in the GitHub repository anthropics/knowledge-work-plugins. That skill includes a reference file at `bio-research/skills/scvi-tools/references/environment_setup.md`, titled "Environment Setup for scvi-tools", which covers installation and environment configuration for the scvi-tools Python package.

The file gives four installation options (Conda, pip only, spatial support and MuData support), a script to verify the installation, GPU configuration, fixes for common issues, Jupyter setup, recommended package versions, and a guide to the API changes between scvi-tools 0.x and 1.x. The Bio-Research plugin can be used with Cowork or installed directly in Claude Code.